**Q: I want a readable log of each step my Claude browser agent takes. Which field holds the operation?**

Read `name`. The browser use tool (`browser_toolset_20260801`) exposes each operation as a separate member tool, so the `tool_use` block's `name` is the operation itself, such as `left_click` or `navigate`. The block is marked `"toolset_name": "browser"`, and `input` holds that member's parameters and nothing more. You won't find an `action` field in it.

```json
{
  "type": "tool_use",
  "id": "toolu_01Ez4kLb1nQ2vXo8sJ9pWm3c",
  "name": "type",
  "toolset_name": "browser",
  "input": { "text": "install" }
}
```

A log line for this call would take `type` from `name` and the typed text from `input`.